**A defined tool is never called**

Sometimes a developer defines a tool in Claude API requests and Claude does not call it at all. Two explanations are likely: the tool's name collides with another tool's name, or the schema describing its input is too generic. Begin by looking through the list of tools for any name that appears twice. Then show Claude what the tool is meant for by supplying concrete sample inputs, which is done with `input_examples`.